An IT consultant is setting up a client that uses Claude through Microsoft Foundry. He has a resource name, a Foundry key and the ID of a file that a tool generated. The script he inherited sends an `Authorization: Bearer` header to `api.anthropic.com`, and he needs the Foundry form.

On Microsoft Foundry, the Download File request authenticates with the `api-key` header and goes to a host built from the resource name:

```bash
curl https://$ANTHROPIC_FOUNDRY_RESOURCE.services.ai.azure.com/anthropic/v1/files/$FILE_ID/content \
    -H 'anthropic-version: 2026-10-21' \
    -H "api-key: $ANTHROPIC_FOUNDRY_API_KEY"
```

He sets `ANTHROPIC_FOUNDRY_RESOURCE`, `ANTHROPIC_FOUNDRY_API_KEY` and `FILE_ID`. The path has an `/anthropic` prefix before `/v1/files/{file_id}/content`, and `anthropic-version` is `2026-10-21`. The download succeeds only for files generated by a tool, such as the code execution tool.